**No pod to exec into means the workspace is unreachable, correct? Self-hosted Claude Managed Agents on Kubernetes, mid-restore.**

Not so. Install `jq` and mount the volume in a temporary pod, with `$SANDBOX` set to the sandbox name and your environment's namespace after `-n`:

```bash
kubectl -n cma get sandbox "$SANDBOX" -o json | jq --arg volume "workspace-$SANDBOX" '{
  apiVersion: "v1", kind: "Pod", metadata: {name: ("copy-" + $volume)},
  spec: (.spec.podTemplate.spec | {
    runtimeClassName, nodeSelector, tolerations, imagePullSecrets, securityContext,
    automountServiceAccountToken: false, restartPolicy: "Never", terminationGracePeriodSeconds: 1,
    containers: [.containers[] | select(.name == "worker") | {
      name: "copy", image, resources, securityContext, command: ["sleep", "3600"],
      volumeMounts: [.volumeMounts[] | select(.mountPath == "/workspace") | .readOnly = true]}],
    volumes: [{name: "workspace", persistentVolumeClaim: {claimName: $volume, readOnly: true}}]})}' \
  | kubectl -n cma create -f - &&
  kubectl -n cma wait "pod/copy-workspace-$SANDBOX" --for=condition=Ready --timeout=5m &&
  kubectl -n cma exec "copy-workspace-$SANDBOX" -- tar -C /workspace -cf - . > "$SANDBOX.tar"
kubectl -n cma delete pod "copy-workspace-$SANDBOX"
```

The pod, `copy-workspace-$SANDBOX`, borrows the `worker` container's image, idles on `sleep 3600`, mounts no service account token, and attaches the PersistentVolumeClaim `workspace-$SANDBOX` read-only. The last line removes it. The copied files are agent-written and untrusted.